An IT administrator at a logistics firm has been asked which integrations were added to the company's Claude organization lately. She wants the answer from a script, without asking each owner what they remember.

The List Connectors endpoint in the beta Organization API on the Claude Platform returns that list:

```
GET /v1/organizations/connectors
```

It lists the organization's Connectors and orders them with the most recently added first. Because of that ordering, the newest additions sit at the top of the response and the older ones follow, so she can read from the beginning to see what arrived last. The path takes no ID, since it covers the organization's Connectors as a whole. When she needs a single Connector, a separate endpoint retrieves it by ID.